**Minimal Python example for streaming Claude's thinking status lines?**

This uses thinking titles, a beta Claude Messages API feature that streams short lines about what Claude is working on. With the Anthropic Python SDK and Claude Opus 5.6:

```python
client = anthropic.Anthropic()

with client.beta.messages.stream(
    model="claude-opus-5-6",
    max_tokens=16000,
    betas=["thinking-display-titles-2026-12-01"],
    thinking={"type": "adaptive", "display": "titles"},
    messages=[
        {
            "role": "user",
            "content": "In five steps, plan a no-downtime move of a 2 TB orders table.",
        }
    ],
) as stream:
    for event in stream:
        match event.type:
            case "thinking":
                print(event.thinking, end="", flush=True)
            case "text":
                print(event.text, end="", flush=True)
```

The call goes through `client.beta.messages.stream`, with the beta name in `betas`. Events of type `"thinking"` carry the titles in `event.thinking`, and events of type `"text"` carry the reply in `event.text`.